**Getting a session name and tab title without typing one**

A Claude Code user who wants a session named but has no name in mind can let the conversation context supply one. That ability arrived in version 2.1.41 on February 13, 2026, and it applied when the command was given no arguments. Five days later, version 2.1.47 added a default behavior of updating the terminal tab title as well. The command behind both is `/rename`.